Anthropic's built-in Artifact types include Slides, Design, Design systems, Claude Docs, Motion and Dashboards. Each of the six has its own organization setting that lets members create it, so the setting for Slides is distinct from the setting for Motion or for Dashboards. Changes to these settings are recorded in the Claude Compliance API, where `GET /v1/compliance/activities` lists them within `ClaudeOrganizationSettingsUpdated` activities.